**Delete a Credential: naming the workspace on AWS and on Google Cloud**

Anthropic's example requests for the beta Delete a Credential endpoint of the Claude API identify the workspace differently by platform. The Claude Platform on AWS request uses a header:

```bash
-H "anthropic-workspace-id: $ANTHROPIC_AWS_WORKSPACE_ID"
```

The Google Cloud (Anthropic managed) request places both the project and the workspace ID in the URL path, ahead of the vault route:

```
/v1/projects/{project}/locations/global/workspaces/{workspace}/invoke/v1/vaults/...
```